When building a container image for a Claude Managed Agents self-hosted worker, the packages needed depend on the SDK language. Archive extraction in Go and Python relies on the standard library, but a TypeScript worker needs `tar` and `unzip` reachable through `PATH`, along with Node.js 22 or later. One requirement applies to the SDK helpers in all these languages: a shell installed elsewhere on `PATH` won't be found, because they need it at `/bin/bash`.